A developer of a language-learning flashcard app has been telling her agent, in its first message, to fetch the project's code before doing anything else. She would prefer to state up front which repository a run works on.

Claude Managed Agents (beta) handles this with a session resource. Passing a `github_repository` entry in `resources` at session creation mounts the repository in the session sandbox. In the Python SDK:

```python
session = client.beta.sessions.create(
    agent=agent.id,
    environment_id=environment.id,
    resources=[
        {
            "type": "github_repository",
            "url": "https://github.com/org/repo",
            "mount_path": "/workspace/repo",
            "authorization_token": "ghp_your_github_token",
        },
    ],
)
```

Here `agent` and `environment` were created earlier. Just two resource fields are mandatory: `type`, which must be `"github_repository"`, and `url`. The `mount_path` chooses the clone directory and `authorization_token` supplies the GitHub token; both are optional, as is `checkout`. The repository belongs to the session call, not to the agent definition.